Before a demo for a community theater, a volunteer needs one small Python script: ask Claude a ticket-pricing question, print how it reasoned, then print its recommendation, all live in a terminal. Streaming thinking summaries on the Claude API covers it. Thinking is Claude's reasoning ahead of the answer, and `"display": "summarized"` streams a summary of it.

```python
client = anthropic.Anthropic()
prompt = "We need $2,400 from 120 seats over two nights. What ticket price works?"

with client.messages.stream(
    model="claude-opus-5-6",
    max_tokens=16000,
    thinking={"type": "adaptive", "display": "summarized"},
    messages=[{"role": "user", "content": prompt}],
) as stream:
    for event in stream:
        match event.type:
            case "content_block_start":
                print(f"\n[{event.content_block.type}]")
            case "content_block_delta":
                delta = event.delta
                match delta.type:
                    case "thinking_delta":
                        print(delta.thinking, end="", flush=True)
                    case "text_delta":
                        print(delta.text, end="", flush=True)
```

The outer `match` handles event types and labels each new block. The inner one separates summary text from answer text, and `end="", flush=True` prints each piece immediately without line breaks. Claude Opus 5.6 delivers its summary once reasoning has ended, so the audience will see a pause first.